Select products for cybersecurity, automation, business process applications, and application development were due to have Claude embedded in them, Anthropic said on October 21, 2026 when it announced its partnership with HCLTech. The products came from HCLSoftware, which under that partnership took the status of an Anthropic ISV partner, with ISV standing for independent software vendor.